The developer of an online board-game hint bot is drafting a table of status codes worth another try, along with a fixed two-second pause between tries. While testing, she sees one 5xx failure surface without being retried and wonders what decided that.

The Anthropic TypeScript SDK (`@anthropic-ai/sdk`) has its own rules for both questions. It normally retries connection errors, timeouts, 408, 409, 429 and 5xx responses. When a response carries an `x-should-retry` header, whose value is `true` or `false`, the SDK follows the header instead of the status code. With retries enabled, a 5xx response marked `false` isn't retried, so that header is the thing to inspect.

The pause is handled as well. Between attempts, the SDK waits as long as the `retry-after` header says, or it uses a short exponential backoff, meaning waits that grow with each attempt. The fixed pause isn't needed.